**Editing Claude Code hooks inside VS Code**

For an event-by-event view of the hooks in a Claude Code session, the VS Code extension (v2.1.269 or newer) offers the **Hooks** item in its `/` command menu. Whether a hook can be changed depends on where it's stored. Those kept in user, project or local settings files can be added, edited and removed. A hook from any other source, such as a plugin or managed settings, is not open to editing.